A Claude Code session that you made reachable from your phone or browser with `/remote-control` or `claude --remote-control` returns when you resume the conversation where it began. In VS Code or the Desktop app, reopen the conversation and check whether Remote Control is on. If it isn't, running `/remote-control` links it back to the same claude.ai session it had before. For a conversation that began in the terminal, the commands to use are `claude --resume` or `claude --continue`.